**Organization settings > Tunnels** is the area of claude.ai where a Claude Enterprise organization reaches its MCP tunnels. Its address is https://claude.ai/admin-settings/tunnels. From there, a person with the Owner or Primary Owner role opens the page for an individual tunnel. Troubleshooting steps for MCP tunnels use the single word "Owner" to cover both roles, and several of those steps depend on what the tunnel's page displays.